**Two Spend Limits API endpoints seem to change a member's cap: the plain POST and the approve one. Interchangeable?**

Both write a per-user override (an individual cap for one Claude Enterprise member), but they differ in what happens to that member's pending request for a higher limit.

- `POST /v1/organizations/spend_limits` writes the override and leaves any pending increase request untouched.
- `POST /v1/organizations/spend_limit_increase_requests/{id}/approve` resolves the request and writes the override in one call.

Pick approve when you're answering a request that a member filed, because the direct call would change the cap while the request stays pending. Each is a `POST`, so your Enterprise Admin API key needs the `write:spend_limits` scope. The API serves Claude Enterprise organizations only, not Claude Platform (Claude Console) organizations.